**My helper function takes a `BetaOrganizationWebhookEndpoint`. It accepts what `retrieve` gives me but not the result of creating a webhook. Shouldn't they be the same type?**

They are two separate types in the Anthropic Rust SDK. The beta call `client.beta().organization().webhooks().create(WebhookCreateParams)` sends `POST /v1/organizations/webhooks` and, once awaited, returns `BetaNewOrganizationWebhookEndpoint`, with `New` in the name.

`BetaOrganizationWebhookEndpoint` is what you get from the two methods that address an existing endpoint at `/v1/organizations/webhooks/{webhook_endpoint_id}`: `retrieve(WebhookRetrieveParams)`, which uses `GET`, and `update(WebhookUpdateParams)`, which uses `POST`. Your helper matches the results of those two methods, while the result of `create` needs code written for `BetaNewOrganizationWebhookEndpoint`.